**Naming a model and learning its limits: Claude Sonnet 5.6 as a case study**

Every request to Claude identifies a model by a string called the model ID. For Claude Sonnet 5.6, released December 21, 2026, that string is `claude-sonnet-5-6` on the Claude API, Microsoft Foundry, Claude Platform on AWS, and both the Google-managed and Anthropic-managed versions of Claude Models on Google Cloud. Amazon Bedrock (bedrock-runtime) is the exception, using `global.anthropic.claude-sonnet-5-6`.

Model IDs are one of three related naming concepts on Claude Platform, alongside aliases and pinned snapshots. All three are explained on the "Model IDs and versioning" page at https://platform.claude.com/docs/en/about-claude/models/model-ids-and-versions, which is the place to read before settling on the string a configuration file will store.

A name tells an application which model to call, and the application often needs to know that model's limits as well. Claude Sonnet 5.6 has a 1M-token context window and a 128K-token maximum output. A developer can copy such numbers into constants, or have the program ask for them while it runs. The Models API serves the second approach: it lets code query a model's limits and capabilities, and its list endpoint is described at https://platform.claude.com/docs/en/api/models/list.

Readers who want the story of the release, as opposed to identifiers and limits, can turn to Anthropic's launch post. That announcement lives on anthropic.com, at https://www.anthropic.com/claude-opus-5-6-and-sonnet-5-6.